**Q: Wouldn't a detailed text description of a figure end up solving the problem for the student?**

It can, and Anthropic's k12-check-for-understanding skill has a rule against it: the description must leave the item's work undone. Claude first names the one thing the item asks the student to do, such as counting parts, identifying a coin or comparing two amounts. It then writes text that still makes a student working from it alone do that thing.

Take a line split into fourths that asks which point is at 3/4. "points A, B, C and D, one on each mark after 0" leaves the counting to the student, while "Point C is 3 jumps from 0" has done it. For a coin-value question, "a small silver coin with a ridged edge" preserves the recognition task, and "a dime" removes it.